**Q: For chargeback I've been exporting every user's Claude spend and summing it by department in a spreadsheet. Is that really the only way?**

There's a shorter route through the Claude Enterprise Analytics API. Group its cost report by RBAC group, meaning the groups your organization set up for role-based access control, and you get spend per group directly. Where those groups correspond to departments, that is your per-department chargeback figure, with no per-user rows to export or add up.

Each request covers at most 31 days. Since cost data can be revised until seven days after a month ends, wait out that window before querying a month's final numbers.